An intern is gathering the headline numbers that readers see first on a new stock report. He needs to know which ones go in the small panel in the corner.

That panel is the rating box. In the report template of the initiating-coverage skill, from the equity-research plugin in Anthropic's anthropics/financial-services repository, it sits in the top left corner of Page 1 and lists six items:

```
Rating:             [OUTPERFORM / NEUTRAL / UNDERWEIGHT / etc.]
Price ([Date]):     $[XX.XX]
Target Price:       $[XX.XX]
52-Week Range:      $[XX.XX] - $[XX.XX]
Market Cap:         $[XX.X]B
Enterprise Value:   $[XX.X]B
```

The rating is a label such as OUTPERFORM, NEUTRAL or UNDERWEIGHT. The price carries its date in parentheses, so the intern has to record when he took it. Market Cap and Enterprise Value are both shown in billions of dollars.